**Privacy, vendor and NDA responses in the legal-response skill**

The Legal Productivity Plugin in Anthropic's knowledge-work-plugins GitHub repository includes a skill, invoked as `/legal-response`, that drafts replies to common legal inquiries from templates. It sorts inquiries into categories. Each category has sub-categories, which are the kinds of message it covers, and key elements, which are what a template in that category should contain. The drafts are not legal advice, and qualified legal professionals should review them before they are sent.

Privacy inquiries come in five varieties: responses about cookies and tracking, questions on the privacy policy, inquiries about data sharing practices, inquiries about children's data, and questions on cross-border transfers. A privacy template should point to the organization's privacy notice and answer specifically, on the basis of current practices. It should also link to the relevant privacy documentation and tell the reader how to reach the privacy team.

Vendor legal questions likewise have five sub-categories. These are responses to contract status inquiries, responses to amendment requests, compliance certification requests, audit request responses and insurance certificate requests. A vendor template cites the applicable agreement, answers the particular question the vendor raised, states any caveats or limitations that are required, and sets out next steps with a timeline.

The category for NDAs (non-disclosure agreements) has four sub-categories. The team may send the organization's standard form NDA, accept a counterparty's NDA with markup, decline the request and explain why, or handle a renewal or extension. The skill lists four elements for these templates: the NDA's purpose, a summary of the standard terms, instructions for execution and expectations about timing.